**Deleting Claude's channel data while leaving Slack intact**

An administrator may want Claude Tag's settings, sessions, and memory for a channel gone while the Slack channel and its messages stay exactly as they are. Channel removal works that way, since nothing in Slack gets deleted, archived, or edited. An organization owner can do it in claude.ai, and a Claude Enterprise organization can make the same removal through the beta Claude Tag API with the Remove Slack Channel endpoint.